`model_request_failed_error` on the stream of a Claude Managed Agents (beta) session with async tools has several possible causes. One is that the workspace doesn't allow the session's inference geography. The error's message doesn't name the geography, so check what the workspace allows. If this is the cause, allow the geography again, and then send a message to the session.